**Reading flagged messages in a loop without exceeding the limit**

A loop that requests one flagged message after another through the Safety Cases API needs to respect the rate limit on message reads when it runs against Claude Models on Google Cloud (Anthropic managed) or Claude Platform on AWS. Whatever the platform, some failures are meant to be retried later. The two statuses that call for a later retry are 503 and 429.